A ski resort's lift-status app scans Claude's sentences with a regular expression, hoping to spot a city name it can pass to its weather function. That scraping is unnecessary on the Claude Messages API, because a tool call arrives as structured data. It is a content block of type `tool_use`, placed in the `content` array of a message whose `role` is `assistant`:

```json
{
  "role": "assistant",
  "content": [
    {"type": "text", "text": "I'll help you check the current weather and time in San Francisco."},
    {
      "type": "tool_use",
      "id": "toolu_01A09q90qw90lq917835lq9",
      "name": "get_weather",
      "input": { "location": "San Francisco, CA" }
    }
  ]
}
```

Three fields describe the call: `id` identifies it, `name` says which tool Claude wants, and `input` is an object holding the arguments. A `text` block often precedes the call, so the app should search `content` for blocks whose `type` is `tool_use` and not assume the call comes first.